A developer building a coding assistant for a game studio watches the build server's load spike whenever the agent investigates a bug. The logs show several shell commands starting at the same moment, along with a handful of file reads. She suspects that her agent loop is duplicating requests.

The pattern matches the default behavior of Claude's latest models, which issue independent tool calls in parallel. During research they fire off several speculative searches together. When gathering context they open multiple files at once, which gets them up to speed faster. They also launch bash commands side by side, and that last habit can be heavy enough to bottleneck the system running them.

Simultaneous calls in her logs are therefore expected. The behavior responds to prompting, so she can ask for sequential execution if the build server can't keep up.